When the file to send to the Claude API sits next to the TypeScript script, an ES module has to work out its own folder without `__dirname`, which is undefined there. Converting the module's URL to a file path and taking the directory name does the job, and the value that supplies that URL is `import.meta.url`. If the path is meant relative to the working directory instead, skip this step and hand `fs.readFileSync` a plain relative path such as `"./sample.png"`.

```typescript
const here = path.dirname(fileURLToPath(import.meta.url));
```